**Q: We use auto mode in Claude Code, and I spotted `classifier_verdict` values of "no_verdict" and "unavailable" in our events. Does that mean the call slipped through unchecked?**

No, those values mean the call was denied. On Claude Code's `tool_decision` OpenTelemetry event, `classifier_verdict` is present when the auto mode classifier allowed or blocked a tool call, or when Claude Code denied the call without a classifier verdict. That last case is reported as `"no_verdict"` or `"unavailable"`.

To follow this activity, filter `tool_decision` to events where `classifier_verdict` is present and read it with `permission_mode` and `tool_name`. The `classifier_category` attribute appears when you set `OTEL_LOG_TOOL_DETAILS=1`.